**I already have `messages` and `system` variables ready for a Claude API call. Shortest TypeScript to get their token count?**

Hand both to `client.messages.countTokens`, along with the model ID:

```typescript
const countResponse = await client.messages.countTokens({
  model: "claude-opus-5-6",
  messages: messages,
  system: system,
});
```

Each of the three parameters describes part of the request you plan to make. `model` is the model ID, `claude-opus-5-6` in this example. `messages` is the conversation, and `system` is the system prompt. `client` is an `Anthropic` instance from `@anthropic-ai/sdk`. Once the awaited call returns, read the number of input tokens from `countResponse.input_tokens`, which you can multiply by the model's per-token input price for a cost estimate.